Two remarks come up in a marketplace team's standup. An engineer says of a new approval step, "The model just decides automatically." A content lead says of the new product blurbs, "It's AI-generated content." Their lawyer runs both through the `is-this-a-problem` skill in the product-legal plugin of Anthropic's anthropics/claude-for-legal repository.

Each appears in the skill's table of traps, statements that sound simple but may have a twist. Automated decision-making without human review is regulated in some jurisdictions, so Claude flags it and researches the rules for the affected users' jurisdictions. The catch: "Who's affected? Is there a human in the loop? Where are the affected users?"

For AI-generated content, output IP and disclosure duties vary by jurisdiction and vendor terms, so Claude flags it and routes it for research. The catch asks about the content type, whether the vendor's ToS (terms of service) addresses output ownership, and who the audience is.